A DevOps engineer turned on machine reporting for Claude Code, then inspected individual metric data points for a computer name and found nothing. She suspects the setting failed.

She is looking in the wrong part of the data. With `OTEL_RESOURCE_INCLUDE_HOST=1`, which requires Claude Code v2.1.326 or later, two attributes are added: `host.name`, the machine's host name, and `host.id`, the operating system's machine ID. Claude Code places them in the resource block of its OpenTelemetry metrics, events, and traces (beta). It does not put them on metric datapoints.

So she should open the resource attributes in her backend. If she needs a machine name on the datapoints themselves, she can declare it in `OTEL_RESOURCE_ATTRIBUTES`, whose keys reach metric datapoints by default.